**Q: I keep telling Claude Code how our project builds and what conventions we follow, and it's getting old. Is there a way to stop repeating myself?**

Run this command once in Claude Code, in your project:

```
/init
```

Claude reads the project and writes a file named `CLAUDE.md` that contains your build commands and conventions, so you can stop re-explaining the basics. You don't have to draft that file from scratch yourself, because `/init` produces it from what Claude finds in the project.

Anthropic's draft launch announcement for Claude Code places `/init` right after setup and before the first real task. The order for a new user is to get Claude Code running, run `/init`, and then try a prompt on the repo they're already working in.